The DCF command in the financial-analysis plugin of Anthropic's anthropics/financial-services repository states an expected range for terminal value in a discounted cash flow model. According to the command, terminal value should amount to 50-70% of enterprise value (EV). Claude is told to check this ratio during the cross-check step, after the DCF is complete, and the command's sample summary marks a figure of 62% of EV as "within normal range".